A nightly cron job at a newsroom checks what files landed in an agent's working folder. The script makes one request to set up the agent and a second to tell it what to do, and when the second fails, a half-started job is left behind.

Claude Managed Agents (beta) can do both in a single call. Passing a `user.message` event in `initial_events` creates the session (an agent instance within an environment) and starts its work together. With the Python SDK:

```python
seeded_session = client.beta.sessions.create(
    agent=agent.id,
    environment_id=environment.id,
    initial_events=[
        {
            "type": "user.message",
            "content": [
                {"type": "text", "text": "List the files in the working directory."}
            ],
        },
    ],
)
```

The message's `content` is a list of blocks, here one `text` block. Since the list of events is non-empty, the session is created in the `running` status. On Amazon Bedrock, most standard session samples need changes before they work.